Building slides from data that is kept in another tool, then sending something back to that tool at the end, is a round trip Claude can make from within a PowerPoint deck. Claude fetches the data from a platform such as Confluence, Notion or Google Drive, creates slides from it, and writes to the platform once the work is finished. The Claude for PowerPoint add-in does this through integrations known as connectors.